A data engineer is in her second week at an insurance firm and still cannot run the nightly pipeline on her own. The setup instructions describe tools that the team dropped long ago, no written steps exist for handling a failed job, and every answer begins with "ask Marco." Her manager wonders whether this counts as a real engineering problem.

According to the `tech-debt` skill in Anthropic's Engineering plugin (GitHub repository anthropics/knowledge-work-plugins), it does: documentation debt is one of the skill's six categories of technical debt. The examples given are missing runbooks, outdated READMEs and tribal knowledge, and the associated risk is onboarding pain.

Each of her obstacles fits an example. The stale setup file is an outdated README, the absent failure steps are a missing runbook, and what only Marco knows is tribal knowledge. Her slow start is the onboarding pain.